The Microsoft Entra ID setup for Workload Identity Federation (WIF) lets Azure workloads authenticate to the Claude API, and it has the same four steps on every Azure platform:

1. Create one app registration in the Entra tenant to serve as the Claude API token audience.
2. Set up the identity that the hosting platform uses.
3. Configure Anthropic with the tenant's Entra issuer, a service account and a federation rule that matches the token's claims.
4. At runtime, exchange the Entra-issued token for an Anthropic access token and call Claude with it.